The token server at a shipping-container tracker asks for more than a standard request: an `audience` parameter, a custom header naming the calling team, and trust in a company-issued certificate. A developer of port-delay agents nearly built a wrapper service to add them.

A self-hosted Claude Managed Agents server with the `gateway` provider and the `oauth_exchange` supplier can customize the request that exchanges a signed assertion for a token. `inference.credentials.exchange.params` adds up to 16 extra request parameters, as a map of name to value. `inference.credentials.exchange.headers` adds request headers for the token endpoint; quote every value. Both maps are file only, with no environment variable. `inference.credentials.exchange.ca_file` is the path of a PEM file with the certificate authorities that the server trusts for the token endpoint.

```yaml
inference:
  credentials:
    exchange:
      params:
        audience: "model-proxy"
      headers:
        X-Team-Code: "0071"
      ca_file: /certs/company-ca.pem
```

An exchange still requires `token_url` and `grant_type`.